**Cost example for Contextual Embeddings (September 2024)**

Contextual Embeddings, where Claude generates a short context for every chunk before embedding, came with a worked cost example in the Claude Cookbook contextual retrieval guide published on September 13, 2024. The example assumed 800-token chunks, 8k-token documents and 100 tokens of generated context, with prompt caching used to reuse each full document across its chunks. Under those assumptions the total cost was $1.02 per million document tokens. The expense was paid once, while building the vector database.